**The three IAM roles of Claude Models on Google Cloud (Anthropic managed)**

Claude Models on Google Cloud (Anthropic managed) is the Claude API, run by Anthropic and reached through a Google Cloud project. Google Cloud handles access, so authorization is expressed as Google Cloud IAM roles. Three roles come predefined, and each one is granted on the project. They form a ladder in which every role contains the one below it.

The lowest rung is `roles/claude.viewer`, displayed as Claude Viewer. It carries every `get` and `list` permission on workspace resources and nothing that writes, so it is a read-only role.

One step up is `roles/claude.user`, displayed as Claude User. A holder can do everything a viewer can and can also create and change workspace resources. Sending messages and counting tokens fall in this category, as does managing batches, files, skills, and Claude Managed Agents resources.

At the top is `roles/claude.admin`, displayed as Claude Admin. It includes all of `roles/claude.user` and adds the permissions that are checked on the Anthropic organization. The distinction is one of reach: an organization-level route acts on the whole Anthropic organization, where other work concerns a single workspace.

The admin role has one more property that the ladder does not make obvious. Google Cloud IAM decides who may open the Claude Console, and among the three predefined roles only `roles/claude.admin`, held on the project, permits it. A person with `roles/claude.user` can therefore send messages through the API and still be unable to open the Claude Console. The read-only viewer role does not open it either, even though browsing might seem like a read-only activity.